Jaz Accounting, an accounting plugin in the Claude marketplace, gives users a simple way to see its range of operations. Its listing says to ask the agent "what can you do?" for the full map. The same listing explains that the plugin has 358 reachable operations, lists 3 meta-tools, and loads operations on demand, so they are not all loaded at the same time.